**Q: Is there a cap on how many video streams I can subscribe to in the Zoom Video SDK? `onVideoCanvasSubscribeFail` keeps handing me different numbers.**

There are several limits, and the number is a reason code that tells you which one you hit. The Windows troubleshooting guide in the Zoom plugin for Claude lists the codes for that callback:

| Code | Reason | Meaning or fix |
|---|---|---|
| 0 | `None` | Nothing listed |
| 1 | `HasSubscribe1080POr720P` | Already have an HD subscription |
| 2 | `HasSubscribeTwo720P` | Maximum two 720p subscriptions |
| 3 | `HasSubscribeExceededLimit` | Too many subscriptions |
| 4 | `HasSubscribeTwoShare` | Maximum two share subscriptions |
| 5 | `HasSubscribeVideo1080POr720PAndOneShare` | Combined limit |
| 6 | `TooFrequentCall` | Add `Sleep(200)` |